Fatima's document-review agent runs for a long time behind a Model Context Protocol (MCP) server. She wants the server to tell her client when the job changes state or finishes, without the client having to ask. She assumes that the agent-focused MCP group decides how that works.

The owner is the Tasks and Events WG (Working Group). In MCP, that group owns Tasks, general event delivery, callback mechanisms, and proactive task-status and completion notifications. These topics are out of scope for the MCP Agents Interest Group, even when an agent is the thing doing the work. The Agents Interest Group does have a role: it provides use cases and requirements to the Tasks and Events WG as input. Fatima should bring a proposal about the notification mechanism to the Tasks and Events WG, while her agent scenario is the kind of use case the Agents Interest Group supplies.